Rendering a preview clip is the slowest thing a video-editing assistant does. When Claude calls the app's custom render tool through the Claude API, the whole conversation stops until the render is finished, even though captions and a title could be drafted in the meantime. The developer has considered faking a result just to unblock the loop.

Async tools address this situation. With async tools, the application answers a slow custom tool's call right away, and Claude keeps working while the tool runs. The render and the other work overlap instead of happening one after the other.

This is one way to take a slow tool off the path the user waits on. How many seconds it saves depends on the model, the workload and the network, so the developer should time it and check quality on an eval.